Claude Opus 5 (`claude-opus-5`) has a base price of $5 / MTok for input and $25 / MTok for output, where MTok means one million tokens. An output token therefore costs five times as much as an input token. Requests sent through the Batch API are discounted by 50%, and the discount covers input and output alike.